# Decision guide: which credential kind for Claude Desktop on 3P with Claude Platform on AWS?

Claude Desktop on 3P (19.9903.0 or later) authenticates to Claude Platform on AWS in one of four ways. In a hand-written configuration, set `inferenceProvider` to `anthropicAws` and name the method in `inferenceCredentialKind`:

| Method | `inferenceCredentialKind` | `inferenceModels` needed | Enterprise Admin Console |
| - | - | - | - |
| AWS sign-in | `interactive` | Yes | **Interactive sign-in** |
| AWS profile | `vendor-profile` | Yes | **Cloud vendor profile** |
| API key | `static` | No | Not available |
| Helper script | `helper-script` | No | **Helper script** |

**Are you trying the connection?** An API key works. Generate it in the AWS Console and put it in **AWS API key** (`inferenceAnthropicAwsApiKey`). Keys from the Claude Console don't work, and an exported file holds the key in plain text.

**Do you configure through the Enterprise Admin Console?** Then the API key method is out, because the console stores no API keys. Choose sign-in, a profile, or a helper script.

**Must the key stay out of the configuration?** Use a helper script, a script on each device that prints the key. Its absolute path goes in **Helper script** (`inferenceCredentialHelper`). When the fleet has both macOS and Windows devices, add the Windows path in the optional **Helper script (Windows)** field (`inferenceCredentialHelperWindows`).

**Does a bootstrap server deliver the configuration?** Plan for user consent. The keys that require it include those for **Workspace ID**, the **AWS SSO** fields, **AWS profile name**, **AWS config directory**, **AWS CLI path**, and both helper script paths. Every method needs **Workspace ID**, so consent applies whichever method you choose.